**Short sessions that keep paying full input price**

Suppose a Claude Agent SDK job runs every 20 minutes with the same system prompt and context, yet each run is billed at full input price. The cache entries from the previous run have expired by the time the next one starts. This happens with API key authentication and on Amazon Bedrock, Google Cloud's Agent Platform, Microsoft Foundry, and Claude Platform on AWS, whenever gaps exceed 5 minutes. On those setups, your own turns use a 5-minute prompt cache TTL by default; `ENABLE_PROMPT_CACHING_1H` requests a longer one.